**How to label and order the log of a Claude API latency search**

A log kept during a measured latency search, the staged method for comparing many speed-ups of a Claude API workload on an eval, stays readable when it uses the method's four terms strictly.

- Write *configuration* only for one particular mix of model, effort and thinking.
- Write *combination* only for a set of changes switched on together.
- Write *pass*, or its synonym *run*, for a set of configurations run interleaved over the same tasks.
- Write *full pass* only when the pass covered the whole eval, less any tasks set aside.

**Opening entries.** After the agreed plan, the log should show the second stage, which has three parts: the baseline (the current setup) is run, five decision rules are written down, and the plan is priced with the final re-run held back. No comparison entry belongs above these.

**Middle entries.** For each pass, record which configurations it contained and whether it was full. For each combination, list the changes it switched on and the configuration it was tried on.

**Closing entries.** Record two chosen results. One is the best at no more than today's cost, and the other is the best within the cost limit per task. Below them, give every kept change a line for its removal: each is taken out once, and that shows its share. If a result kept caching and two other changes, the log has three removal lines for it. The last entry is the fresh pass that re-runs both results.